**What is `truncated` telling me?**

*It came back set on a user profile response for Claude Platform OAuth. Meaning?*

It relates to `oauth_connections.data`, the list of that user profile's connections to your OAuth app in the `GET /v1/user_profiles/{id}` response. The list holds up to 100 connections, and `truncated` is set when it might be incomplete, so don't treat what you received as the full set in that case.

The list is returned for any status: `connected`, `disconnected` and `not_connected` profiles all have it. Its presence therefore says nothing about whether the customer is linked, and `connection_status.type` is the field that answers that. The lookup needs the `user-profiles-search-2026-08-30` beta header, and Claude Platform OAuth itself is a Beta Service.